A payment that must wait for an approval needs a gate in the application's code. Suppose the approval is a slow custom tool call on the Claude Messages API, answered at first with `status: "running"`. A supporting model such as `claude-sonnet-5-6` continues to work in the meantime and can call the payment tool while the approval is still pending. The same holds for a deploy that depends on a check. This is why developers who adopt async tools plan safe handling of tool output before they build.